A public library's developer wired a wall-clock timer into the catalog web app so that, once a week, it kicks off an agent that looks for duplicate book records. The timer code has nothing to do with the catalog, and nobody can tell which weeks it fired.

Claude Managed Agents covers this with scheduled deployments, a beta feature. A scheduled deployment lets an agent start sessions autonomously on a recurring cron schedule, so the duplicate check happens on a predictable cadence without the web app triggering it.

The interface is the Deployments API, which is part of the Claude API. Through it the developer creates the deployment, manages it, and inspects its run history. In the Python SDK, creation is `client.beta.deployments.create(...)`, which takes the session configuration for each run together with a `schedule`.